An IT administrator at a housing association has been asked to get Claude talking to the residents' car chargers, and she wants to know what to prepare first. The chargers are managed through Monta, so she is installing the Monta plugin from the Claude marketplace. The plugin requires Monta API credentials, which come as two values: a Client ID and a Client Secret. Both are created in Monta Hub, so that is her first stop. After installing the plugin, she runs this command:

```
/monta:setup
```

The plugin's setup skill is meant for this moment. It connects Claude to the Monta API and verifies the connection, and it is also the skill for anyone who asks how to get Monta API credentials in the first place.